# Code review: a launch script for Claude Code 2.1.326

A teammate submitted this script, written against an earlier release, for machines that had updated to Claude Code 2.1.326 (November 16, 2026).

```bash
claude --bare --bg
claude --await-initialize --bg
claude --await-initialize --worktree --tmux
```

**Line 1.** Which API key does this run on? For `--bare` sessions on an unapproved API key, 2.1.326 made `claude --bare --bg` exit with an error if the background service lacks the key. Starting in the foreground and backgrounding later is not a dependable substitute, because moving such a session to the background became refused in most setups.

**Lines 2 and 3.** Both combinations are rejected. Neither `--bg` nor `--worktree --tmux` ever read the initialize request, so older versions started the session without the fields that the request carries. Version 2.1.326 refused `--await-initialize` with either one. Drop that flag from these lines, or drop the option that it conflicts with.

**Line 3, once fixed.** Worktree creation was one of three operations, along with `/teleport` and IDE checkouts, that began running git with a stricter `PATH`. If the repository relies on a git filter or helper, it may need to be configured with its full path.

**If this job moves to a self-hosted runner.** On Linux and macOS, runner sessions with no `gh` installed were given a built-in `gh api` by default in this release. It goes via Anthropic, which adds the session's GitHub sign-in, if any. The option `--use-anthropic-gh false` turns it off, so choose deliberately.